**Why is hookSpecificOutput dropped by my Claude Code Elicitation hook?**

*Valid JSON, exit code 1. That works for my `PreToolUse` hooks. Not here?*

Not here. On `Elicitation` and `ElicitationResult`, the two events that fire within MCP tool execution, Claude Code applies `hookSpecificOutput` only when the hook exits 0. With any other exit code, including 1 and 2, that output is ignored. The behavior you remember belongs to events such as `PreToolUse`, where schema-valid JSON can still decide the outcome after exit 1. For these two events, make sure the script ends with exit 0 whenever you want its `hookSpecificOutput` to take effect.